**I can't find a separate validation value for my KMS key policy on Claude Platform on AWS. Where is it?**

That platform doesn't have one. On Claude Platform on AWS, your organization's own customer-managed encryption key (CMEK) is validated at attach time against the Workspace's own `compartment_id`, the read-only identifier of its encryption compartment on the Anthropic Terraform provider's `anthropic_workspace` resource. If your key policy uses the compartment condition, add that value to the policy before attaching the key.

The separate value applies to organizations that are not on Claude Platform on AWS. For them, the required key configuration described in the CMEK integration guide includes a separate value used during key validation.